Offline eval accuracy for an analytics agent should be ~100%, Anthropic's data team advises in its June 3, 2026 article. Every correct answer should also be hitting the semantic layer (the compiled metric and dimension definitions), if the organization has one. The team adds a caution: this level of accuracy doesn't mean the system will never produce a wrong answer. It shows only that there are no obvious gaps, and that holds only with proper eval coverage.